**Worried about a race: if I roll back a Claude Enterprise plugin now, can a build that's still being scanned replace my rollback when its scan finishes?**

No. In the Plugins API, a successful served-version change (`POST /v1/organizations/plugins/{plugin_id}`) cancels any wait on the plugin. The version that was waiting for its content scan therefore will not go live by itself.

That build is not discarded. It stays stored with the plugin's other versions and is served only if someone chooses it. To release it later, call the same endpoint with its ID in `served_version_id`. When content scanning is on, it must by then be a version members can be served, or the request fails with `409 scan_pending` or `400 scan_failed`. Your rollback also pins the plugin, and a pinned plugin cannot be unpinned.